**`codeModeWithSandboxEnabled` in Claude Desktop**

`codeModeWithSandboxEnabled` is a setting that Claude Desktop v19.39161.1 (2026-12-17) added for third-party (3P) deployments. It shipped off by default. Setting it to `true` let people on cloud providers use Code Mode, an experimental feature, in deployments where the administrator requires the Code sandbox. The tradeoff was that Claude's scripts then ran outside that sandbox. Where Claude Code's managed settings required a sandbox as well, the administrator also had to set `sandbox.allowCodeMode` to `true` in those managed settings.